**The Amplitude Connector in the Claude Marketplace**

Amplitude is listed as a connector in the Claude marketplace on claude.com, where its one-line summary reads "Search, access, and get insights on your Amplitude data." The connector links a user's AI workflows to Amplitude's platform, which the listing describes as a behavior analytics and experimentation platform. An "Add to Claude" link appears on the listing page.

The component that does the connecting is called the Amplitude MCP server. According to the listing, this server integrates AI assistants with a user's product data. It names three actions that users can take (search, analyze and query) and five kinds of objects those actions reach: charts, dashboards, experiments, feature flags and metrics. The listing says this work happens directly from the user's AI interface.

Beneath that description, the listing names 24 tools. Each tool name begins with one of seven verb prefixes: `get_`, `manage_`, `query_`, `render_`, `run_`, `search_` or `use_`. Four of these prefixes cover several tools apiece, while the other three each belong to a single tool:

- `query_` appears only in `query_amplitude_data`.
- `render_` appears only in `render_amplitude_chart`.
- `run_` appears only in `run_amp`.

The remaining 21 tools are spread across the `get_`, `manage_`, `search_` and `use_` groups. The listing presents all 24 by name only, without a description of what each individual tool does.